JWT verification in Workload Identity Federation on Claude Platform checks the signing algorithm and the key ID at exchange time. Anthropic accepts asymmetric algorithms from the RSA and ECDSA families only: ES256, ES384, ES512, RS256, RS384, RS512, PS256, PS384 and PS512. The HMAC algorithms `HS256`, `HS384` and `HS512` are rejected, and so is `none`. The JWT header also has to carry a `kid` (key ID) matching a key in the issuer's JSON Web Key Set (JWKS), and a token lacking `kid` is rejected.